**All output spent on thinking, no answer: start over?**

*Ran a hard planning problem through the Claude API. The response hit `max_tokens` while still thinking, so I got zero answer text. Do I have to throw that work away and begin from scratch?*

No. The Claude API's Resumable Messages feature covers this case: when thinking uses all of `max_tokens`, it lets Claude continue the same reasoning in another request.

It happened because thinking and text share one output limit, and here the thinking took all of it before the answer began. For future requests of this kind, raise `max_tokens` when the problem needs the reasoning, or lower effort when it doesn't.